**Two beta namespaces in the Anthropic C# SDK**

Writing a method signature stalled a developer on an astronomy club's observing planner. Her C# method takes the message from a beta Claude call, so she imported `Anthropic.Models.Beta`, the shortest namespace that sounded right, and the type still would not resolve.

The Anthropic C# SDK splits beta material across two levels. `Anthropic.Models.Beta` contains shared beta constants. The types for the beta messages endpoint are one level deeper, in `Anthropic.Models.Beta.Messages`. `BetaMessage` is there, and so is `BetaRequestMcpServerUrlDefinition`, which the planner would need for defining an MCP server by URL in a request.

```csharp
using Anthropic.Models.Beta;           // shared beta constants
using Anthropic.Models.Beta.Messages;  // BetaMessage, BetaRequestMcpServerUrlDefinition
```

The second line fixes her signature. Those deeper types are the ones that `client.Beta.Messages.*` calls use.